Should each new run pick up the newest agent configuration, or stay on a known one? Claude Managed Agents (beta) lets the developer answer that every time a session starts. Passing only the agent's ID as a string, as in `agent: "agent_abc123"`, selects the latest version. Supplying `{type: "agent", id, version}` fixes the session to a chosen version. Either form goes to `sessions.create()`, the SDK method for `POST /v1/sessions`, which is called on every run.